**API keys for plugins** is a toggle in **Organization settings > Capabilities** on Claude's Team and Enterprise plans. An Owner has to turn it on before members can save their own API key for a site used by a plugin in Claude Science, Claude's set of science plugins. If that site is still waiting to be allowed, the Owner also allows it on the same settings page.